**Q: After a fold, my main agent calls tools that modify records, and all calls go through one shared backend. What safeguards does the single-agent-loop-kit recommend?**

A: Two of the tool guidelines in Anthropic's single-agent-loop-kit apply. First, mark the tools that change something. The marking lets the harness, the code that runs the agent loop, put an approval step in front of those tools. Second, the kit says "Only run what you declared." The code that executes the main agent's tool calls should accept the tools it was given and nothing else. In your setup, that means the executor should not pass an arbitrary tool name through to the shared backend.